Gareth looks after CI for a team whose private repository has two workflows: one scans pull requests for vulnerabilities, and another scans everything on a schedule. He wants both on one known release of the scanner.

The Claude Security plugin for Claude Code runs in GitHub Actions, and the `uses` value on a step selects the version. Version 0.13.1 corresponds to this line:

```yaml
uses: anthropics/claude-plugins-official/plugins/claude-security@0fbfda5a91f4adc311daca25acc99132f40f0b6e
```

Gareth searches both workflow files and sets that value on every `claude-security` step, not just the first. The job still requires a GitHub-hosted Linux runner on GitHub.com plus Anthropic API access or a third-party provider, and it should run only in a repository where everyone with push access is trusted.